A user profile marked as non-promptable can cover many end customers at once. On Claude Platform, when you offer Enterprise Frontier Safeguards (EFS) to your own customers through a non-promptable offering, one such profile can cover all of the offering's end customers except those who must be eligible. The ones who must be eligible store their own safety data and review their own Safety Cases. Create a separate user profile for each of them.